**I deleted the chat, so Claude has forgotten what I told it there, right?**

Not if memory was on. Memory is the feature that lets Claude keep context between chats, and deleting a chat doesn't erase what Claude remembered from it. To get rid of something it retained, delete that individual memory, which each person is able to do. On Claude Team and Enterprise plans this matters only where memory is active: an Owner has turned it on under Organization settings > Capabilities, and you have switched it on for yourself under Settings > Memory. Until you take that second step, memory stays off for you.